Attestations about security controls in claude.ai can remain in Anthropic's storage while no one is able to view or clear them on the Security posture page. Both the structured fields and the written comments persist during such a period. This situation arises when Security posture is turned off for the organization, or when the feature is not available to it.